Claude Platform on AWS and Claude in Amazon Bedrock differ in billing and in management tools. The first is billed through AWS Marketplace and managed in two places: the AWS Console and the Claude Console (`platform.claude.com`), which is accessed through the AWS Console. The second is an AWS-native service. It is billed as AWS service usage and managed in the Amazon Bedrock console.